A Monday at-risk routine is a second routine, or recurring instruction, that a user can add in the same Claude Tag direct message (DM) that holds their meeting prep. On Monday morning, Claude reads the user's calendar, deadlines and open threads. It then says which items are at risk and explains why.